A design review stalls at a freight-quote assistant for shipping brokers. The mockup has a button that lets a broker connect its Claude organization and pay for its own usage, but the designer picked a shade by eye and pasted in a logo found through an image search.

Neither guess is needed. The feature behind the button is Linked billing, part of Claude Platform OAuth, where customers approve an app and the app bills requests to them. Anthropic's OAuth apps documentation specifies the colors and the logo of the "Link your Claude organization" button, alongside its HTML and CSS. The designer should replace the improvised shade and image with the documented ones.

The team should also plan around the feature's status: Linked billing is in beta on the Claude API, so endpoints, parameters and behavior can change, and it might not suit production use.